Weekly flyers pile up in a grocery deals assistant. Each flyer matters for seven days, and the developer tracks upload dates in a spreadsheet and clears old ones by hand on Mondays.

The Claude Files API can retire each flyer automatically. Including the `expires_in_seconds` form field in the upload (`POST /v1/files`) gives the file a lifetime. The value is an integer between 3,600 (1 hour) and 7,776,000 (90 days), so one week is 604800.

The resulting `expires_at`, an RFC 3339 timestamp, appears on every file response, provided the request omits the old `files-api-2025-04-14` beta header. For files uploaded without an expiration, such as the store's permanent product guide, the field is `null`.

Expiration is set once, at upload, and cannot be changed. If a promotion runs longer than planned, the lifetime cannot be extended, and flyers already stored without one cannot be given one afterward.